**How a support ticket can run code in an eval reviewer's browser**

Consider a support ticket containing a `<script>` tag that gets picked as an input for a Claude app eval. If its text is pasted into page markup and opened, the reviewer's browser may execute the script. Transcripts and logs carry the same risk, since all three sources are untrusted text. The exposure comes from the ad-hoc, hand-written HTML review page, so eval inputs should not be shown through one.